`memory_subject`, in each role's `executor.py` in the anthropics/commerce-agents reference agents, identifies whose memory is involved: the shopper's `user_id` or the operation's `merchant_id`. Four controls hold on every path without changing prompt or tool bytes: `memory_retention_days` (`with_retention`), `MemoryStore.delete_fact`, `MemoryStore.clear` and `enable_memory`. The examples expose read and delete routes through `install_memory_routes` in `examples/demo_common/memory.py`, and `clear` belongs in account deletion.